When `terraform init` fails after searching for `hashicorp/anthropic`, check the modules that use the Anthropic Terraform provider. Terraform looks for that address when a module uses the provider's resources or data sources without declaring where the provider comes from. The requirement applies to every such module individually. Fix it by opening the module's own `required_providers` block and setting the provider's address:

```hcl
source = "anthropics/anthropic"
```